**Editing pass: four lines to fix in the internal wiki**

The wiki entry covers Enterprise Frontier Safeguards (EFS), a beta offering, on Claude Models on Google Cloud (Anthropic managed). Each quoted line is wrong, and its replacement follows.

> "Click any Claude Console link to begin."

Replace it with: "First open https://console.cloud.google.com/agent-platform/claude-platform, select the project, select **Anthropic managed**, and click **Open Claude Console**." The order matters because each Console link opens in the Anthropic organization that the browser is signed in to, which may be a different one.

> "Enable EFS in the Default Workspace and pick the models it should cover."

There are two errors here. The Default Workspace can't use EFS, and there is no picking: a workspace with EFS on applies it to all requests and all models. Replace the line with: "Send the traffic that needs EFS to its own workspace, and keep other traffic elsewhere."

> "Attach our key whenever convenient. It changes nothing else."

Using your own key first requires customer-managed keys to be turned on for the organization. Attaching the key also turns on Access Transparency for that workspace, which records Anthropic personnel access to the data it covers. Replace the line with: "Attaching a customer-managed key turns on Access Transparency for the workspace, and it can't be turned off afterward."

> "A BAA covers EFS workspaces like any others."

A Business Associate Agreement doesn't extend to EFS, which is not a HIPAA-eligible service. Replace the line with: "Do not send protected health information (PHI) to a workspace that uses EFS."